**Q: I assumed the You.com Agent Skills plugin was just a web search wrapper. Is that all it does?**

No, search is only one of five areas. According to its listing in the Claude plugin marketplace, the You.com Agent Skills plugin has skills for search, contents, research, finance, and integration discovery. Beyond those skill areas, the plugin includes guidance covering MCP, ARD, API keys, OAuth, and MPP/x402 payments. So someone installing it gets finance and integration-discovery skills alongside the search and research ones, plus help with API-key and OAuth setups and with MPP/x402 payment handling.